**Checklist: taking someone off a project in the Claude Console**

Use this list when a colleague leaves one Claude Platform workspace (a project, environment or team area within the organization) but stays in the organization.

- [ ] **Check the person's organization role.** Organization admins and billing members can't be removed from workspaces for as long as they hold those roles. Admins inherit Workspace Admin access everywhere, and billing members inherit Workspace Billing access everywhere.
- [ ] **Open the Members page** at `platform.claude.com/settings/members`.
- [ ] **Set the Workspace dropdown to the workspace in question.** Read its value before going further. When it shows **All**, the **Remove member** action removes the person from the entire organization.
- [ ] **Open the More actions menu** (three dots) at the end of the person's row and select **Remove member**.
- [ ] **Click Remove** to confirm.

**If the workspace is Claude Code.** Anthropic creates this workspace automatically when a member first signs in to Claude Code with a Claude Console account, and each member gets a per-user key in it. That key stops working when its owner is removed from the workspace or the organization. Archiving the workspace is the wrong tool for cutting off one person. An archive can't be undone, and afterward no member of the organization can sign in to Claude Code through Console billing.

**If you run on a cloud platform.** Members aren't assigned to workspaces on Claude Platform on AWS or on Claude Models on Google Cloud (Anthropic managed), so access there is changed through the cloud provider's identity and access management (IAM).